On Monday a sales team notices that their proposal-writing skill in Claude behaves differently than it did on Friday. The operations lead wants to know whether members were switched to another version.

The version members get is called the served version, and the Claude API's compliance activity feed logs changes to it as `claude_skill_served_version_updated`. The activity appears when an administrator or the owner chose a version, when a saved version became the served version, or when an accepted library submission was published into the skill.

That type alone can miss a change. A new version that is served as soon as it is saved may appear only as `claude_skill_version_created`, so the lead should request both:

```
GET /v1/compliance/activities?activity_types[]=claude_skill_served_version_updated&activity_types[]=claude_skill_version_created
```

For a skill that works as a plugin, `claude_plugin_served_version_updated` and `claude_plugin_version_created` are recorded instead.